The Code with Claude session on running an AI-native engineering org, given by Fiona Fung, has a description that opens with an argument about agentic coding. It considers the point at which agentic coding stops being an individual tool and becomes the org-wide default. At that point, the description says, "the tool isn't the hard part…your processes are."